**Splitting a migration into parallel workstreams**

Breaking a migration into parallel work requires knowing how files depend on each other: which go first and which belong in one batch. Explicit manifests supply this for some languages and codebases, while legacy code and many popular languages like C/C++ and Python require discovery. Anthropic's July 2026 migration article says agents deployed by Claude Code can write and run a deterministic script for the job, and the Migration starter kit's prompt sets up a review-and-fix loop through a workflow. That kit generalizes the process; neither Jarred Sumner's nor Mike Krieger's port ran on it. The output is the dependency map.